Trailing whitespace and missing parentheses fail CI in Anthropic's Ruby SDK repository, while long lines never do, because rubocop is run there with `Layout/LineLength` excluded. Formatting as such goes unchecked by CI, so running `./scripts/format` over the entire tree reflows long lines and restyles untouched files in `rbi/` and `sig/`. To keep a change limited to what was edited, the contributor guide CLAUDE.md in anthropic-sdk-ruby recommends something like `bundle exec rubocop -a <files>` on the touched files alone.